**Competing hypotheses with a Claude Code agent team**

Investigating with competing hypotheses is a pattern for Claude Code agent teams (experimental, off by default) when a bug's root cause is unclear. Teammates are made explicitly adversarial:

```text
Users report the app exits after one message instead of staying connected.
Spawn 5 agent teammates to investigate different hypotheses. Have them talk to
each other to try to disprove each other's theories, like a scientific
debate. Update the findings doc with whatever consensus emerges.
```

The debate avoids the anchoring of sequential investigation. A theory that survives it is much more likely to be the actual root cause.